The dcf-model skill in Anthropic's financial-services repository tells Claude to document hardcoded values in a Discounted Cash Flow model with cell comments, added at the moment each value is created. The comment format is:

```
Source: [System/Document], [Date], [Reference], [URL if applicable]
```

Every blue input must have its comment before work moves to the next section of the model. Leaving the comments until the end is not allowed, and neither is writing "TODO: add source".